**When I look up how a feature works, which rules apply to Claude Models on Google Cloud (Anthropic managed): the Claude API's or Vertex AI's?**

Follow the Claude API's. Anthropic operates this offering, and it behaves as the Claude API apart from documented platform-specific exceptions, such as Google credentials in place of API keys, unavailable MCP tunnels in Managed Agents, and most of the Admin API being absent. Check per-feature availability before you depend on something.

Vertex AI is a separate offering that Google operates, with its own endpoints, request format and feature set. Its feature limits don't carry over, and its `AnthropicVertex` client is the wrong one here. In Python, the client for the Anthropic managed offering is the beta `AnthropicGoogleCloud`:

```python
from anthropic import AnthropicGoogleCloud

# Project and workspace ID come from environment variables
client = AnthropicGoogleCloud()
```